**Claude for Teachers: availability to US K-12 schools and districts**

Claude for Teachers is an Anthropic product for educators. Anthropic announced on the Claude changelog that it had become available to US K-12 schools and districts through a free Enterprise offering. With this offering, a school or a whole district can bring Claude for Teachers to every one of its teachers. The zero price carries a condition: it is free for qualifying organizations. The changelog entry lists the product as Claude and the account type as Enterprise.